# How to redeem a Claude Tag pairing code before it expires

A pairing code links a Slack workspace to a Claude organization during Claude Tag setup. A Slack admin requests the code in Slack, and it's then pasted on the setup page at `claude.ai/admin-settings/claude-tag`. The console's error messages call it a claim code.

1. Open the setup page first, since the code expires 15 minutes after Claude posts it.
2. Have the Slack admin send this message:

   ```
   @Claude connect
   ```

3. Read Claude's reply. On Slack Enterprise Grid, a Grid org admin receives two codes: a workspace code that starts with `workspace_` and a Grid-wide code that starts with `enterprise_`.
4. Paste the code on the setup page right away. Each code works only once.

## If the console rejects the code

**The claim code is invalid, expired, or already used.** One of three things happened: the code was redeemed earlier, it timed out, or it came from a different workspace. Ask the Slack admin to send `@Claude connect` again and paste the new code without delay. You don't need to reinstall the app.

**Already connected to a different organization.** This rejection also happens at the moment you paste a workspace pairing code during setup, and it means the workspace is paired with another Claude organization. Keep it apart from a similarly worded message, "This workspace is connected to a different Claude organization", which a person gets when connecting their own Claude account through **Connect Claude account**. The two errors have different fixes.